A reply from Claude does not by itself prove that Workload Identity Federation is working for an Idira Secure Workload Access (SWA) workload that reads a spiffe-helper token file. The SDK may have used another credential, such as `ANTHROPIC_API_KEY` or `ANTHROPIC_AUTH_TOKEN`. The setup is confirmed when the reply arrives and the Claude Console also records a successful token exchange. That record is on the Workload identity page, under the **Authentication events** tab (`platform.claude.com/keys/workload-identity?tab=history`).